Lena does all her front-end work in VS Code and talks to Claude Code through its VS Code extension. Whenever she needs to adjust a plugin, she has been opening a separate terminal, which breaks her concentration.

The extension has its own plugins dialog. A plugin adds skills, agents, hooks, and MCP servers to Claude Code, and she can manage her plugins by typing this in the extension's prompt box:

```text
/plugins
```

The command has an "s" at the end, unlike the `/plugin` command used in terminal sessions. The dialog has a **Plugins** tab for turning plugins off or uninstalling them and a **Marketplaces** tab for adding, updating, or removing marketplaces. Changes Lena makes in the dialog apply to the sessions open in that VS Code window.